Tom Pryor, Head of Product at ClassDojo, said in Anthropic's case study that "Unlike most education companies, we started small—one teacher and classroom at a time." In his account, ClassDojo did not go top-down to school districts and instead built a simple communication app that teachers, kids and families could start using right away. The case study says this grassroots growth gave ClassDojo a deep understanding of classroom needs and built trust with millions of users, which it calls essential for introducing AI responsibly.